**I assumed Security Center in Claude Enterprise only covers the chat app. Our developers mostly use Claude Code, so it won't tell us much, right?**

That assumption is mistaken. Security Center on Claude Enterprise covers the security settings for three things: chat, Cowork, and Claude Code. An organization whose developers work mainly in Claude Code can therefore review those settings on the same page as the ones for chat and Cowork. The review is also not limited to Owners. According to Anthropic's changelog announcement, Claude Enterprise Owners and the members they choose can look over these settings in Security Center.